**Seeing only one project's background sessions**

Opening Claude Code's agent view from inside a repository does not filter the list to that repository. By default, background sessions from all of your projects appear together, so one working in a repository and another in a different worktree both show up. To cut the list down to sessions started under a particular directory, name that directory with the `--cwd` option, as in `claude agents --cwd ~/projects/my-app`. Sessions that have since moved into a worktree in `~/projects/my-app/.claude/worktrees/` are still included. Agent view is a research-preview feature.